During code review, a tech lead at a sports analytics firm reads a colleague's initialization code for a Linux program that will process unprocessed video frames, screen share and audio from Zoom sessions. She wonders whether anything has to be set about how that data is held in memory. The Zoom plugin's Video SDK for Linux architecture guide, published in the anthropics/knowledge-work-plugins repository, gives a firm rule: always use heap mode for raw data. The setting lives on `ZoomVideoSDKInitParams`, the parameters passed when the SDK is initialized, and it has one field each for video, share and audio. All three take `ZoomVideoSDKRawDataMemoryModeHeap`.

```cpp
ZoomVideoSDKInitParams init_params;
init_params.videoRawDataMemoryMode = ZoomVideoSDKRawDataMemoryModeHeap;
init_params.shareRawDataMemoryMode = ZoomVideoSDKRawDataMemoryModeHeap;
init_params.audioRawDataMemoryMode = ZoomVideoSDKRawDataMemoryModeHeap;
sdk->initialize(init_params);
```

Her review comment asks for those three lines before the call to `initialize`.